From old emails and meeting notes, a developer at a health insurer has pieced together her own list of which Claude capabilities may handle member medical details. She's building a claims-letter drafter on Claude in Microsoft Foundry and doesn't trust the list.

Anthropic publishes the reference she needs. The HIPAA Implementation Guide, available at https://trust.anthropic.com/resources, gives the requirements and the covered features for HIPAA readiness, the arrangement for organizations that handle protected health information (PHI).

Claude in Microsoft Foundry is an eligible service for that arrangement if the insurer has a Business Associate Agreement (BAA) with Anthropic, has the HIPAA configuration enabled on its Azure subscription, and, for deployments hosted on Azure, has a BAA with Microsoft. She can compare each feature her drafter uses against the guide. Before sending PHI, she should also review the exclusions, one of which is Claude Code through Microsoft Foundry.